# Code review: a local server's `server.json` for the MCP Registry

This pull request prepares a local Model Context Protocol (MCP) server, distributed as an npm package, for the MCP Registry (in preview). The excerpt under review:

```json
{
  "version": "^1.2.3",
  "packages": [
    {
      "registryType": "npm",
      "identifier": "@my-username/my-server",
      "version": "1.2.3",
      "transport": {
        "type": "stdio"
      }
    }
  ]
}
```

**Reviewer:** The top-level `version` has to change. `^1.2.3` reads as a range, and the registry prohibits range-like strings as a guard against mistakes. Switching to `~1.2.3`, `>=1.2.3`, `<=1.2.3`, `>1.2.3`, `<1.2.3`, `1.x`, `1.2.*`, `1 - 2` or `1.2 || 1.3` would not help, since those are prohibited too.

**Author:** Could I use a prefixed string in the style of `v1.0`?

**Reviewer:** Prefixed versions are allowed, but they are not among the recommended formats. For a local server, the server version should be the same as the version of the underlying package so that nobody is confused about what they are getting. The npm package is at `1.2.3`, so use that.

**Author:** And a release date such as `2025-06-18` for later releases?

**Reviewer:** That is a non-semantic date. If a server has been publishing semantic versions and then publishes a nonconforming one, the new version is marked "latest" even when it would otherwise sort before the others.

Please settle this before publishing. The version string and the other metadata cannot be changed once published, and every publication needs a unique version. The fix is one line:

```json
{
  "version": "1.2.3",
  "packages": [
    {
      "registryType": "npm",
      "identifier": "@my-username/my-server",
      "version": "1.2.3",
      "transport": {
        "type": "stdio"
      }
    }
  ]
}
```